**Do I generate my own ID for the reply?**

*New to tool use on the Claude API. When I answer a memory tool call, the reply has a `tool_use_id`. Should that be a fresh unique ID from my side?*

Don't create one. Copy the `id` from Claude's `tool_use` block, the block that requested the memory operation, into `tool_use_id` on your `tool_result` block. In Anthropic's customer service example, the call with `id` `toolu_01C4D5E6F7G8H9I0J1K2L3M4` asks to `view` `/memories` and is answered like this:

```json
{
  "type": "tool_result",
  "tool_use_id": "toolu_01C4D5E6F7G8H9I0J1K2L3M4",
  "content": "Here're the files and directories up to 2 levels deep in /memories, excluding hidden items and node_modules:\n4.0K\t/memories\n1.5K\t/memories/customer_service_guidelines.xml\n2.0K\t/memories/refund_policies.xml"
}
```

In that example `content` is a text string: a directory listing here, and the file's contents when Claude views a file.